**Q: I'm porting raw HTTP calls to the Anthropic Go SDK. Which methods replace my POST and GET requests to /v1/organizations/service_accounts?**

Both are on the beta service `client.Beta.Organization.ServiceAccounts`. The POST becomes `New`, which creates a service account from an `anthropic.BetaOrganizationServiceAccountNewParams` value and returns `*anthropic.BetaServiceAccount`. The GET on that same path becomes `List`, which takes `anthropic.BetaOrganizationServiceAccountListParams` and returns `*pagination.PageCursor[anthropic.BetaServiceAccount]`.

```go
// newParams is an anthropic.BetaOrganizationServiceAccountNewParams
account, err := client.Beta.Organization.ServiceAccounts.New(ctx, newParams)

// listParams is an anthropic.BetaOrganizationServiceAccountListParams
page, err := client.Beta.Organization.ServiceAccounts.List(ctx, listParams)
```

Neither method takes a positional ID, since /v1/organizations/service_accounts has no ID in the path. The arguments are the context and the params value.